**Keeping a trace connected when another HTTP client calls Claude (Java)**

A Java service might build its Claude API requests by hand, or use some client other than the Anthropic SDK. For API spans to join that service's OpenTelemetry traces, each request's headers have to carry the trace context of the span that is active. With `requestBuilder` as the request being built, one call writes those headers:

```java
W3CTraceContextPropagator.getInstance().inject(Context.current(), requestBuilder, HttpRequest.Builder::header)
```

The class responsible is `W3CTraceContextPropagator`, through its `inject` method.